Async tools are an exception to the broad feature coverage of the Claude API's Message Batches API, which runs Messages API requests asynchronously. For batches, the exclusion covers two things: the wait tool, and a `status` field on a `tool_result`. A batch request can use neither. Tool use in general stays available, along with vision, prompt caching and most other Messages API features.